**Q: My tool ran fine and I have a Pydantic object as the result. How do I get it back to Claude so it can reply to the user?**

Make a second `client.messages.create` call, as the Claude Cookbook Pydantic tool use recipe (April 12, 2024, Python SDK) does. Pass `tools` again along with three messages: the original user message, Claude's first reply as the assistant turn, and a `user` message containing a `tool_result` block. Here `message` is Claude's first response, `tool_use` is its tool call block, and `MODEL_NAME` is `"claude-opus-5-5"`:

```python
response = client.messages.create(
    model=MODEL_NAME,
    max_tokens=4096,
    messages=[
        {"role": "user", "content": user_message},
        {"role": "assistant", "content": message.content},
        {
            "role": "user",
            "content": [
                {
                    "type": "tool_result",
                    "tool_use_id": tool_use.id,
                    "content": str(save_note_response),
                }
            ],
        },
    ],
    tools=tools,
)
```

The Pydantic result, `save_note_response`, is converted to a string with `str()`, and `tool_use_id` carries the id of the call.